The Claude `sub`, the value your server uses to look up a person's account after signing in with Claude (beta on Claude Platform), must not be stored on the account that the browser was already logged in to when the person signs in as someone else. This case arises in connector sign-up when you chose to treat a logged-in person as logged out. Which account to use is your decision. Log the person in to the chosen account and name it on your permission screen.